**How a connector reports sign-up outcomes back to Claude**

Signing in with Claude is a beta service that lets a new user create an account with your product while adding your connector in Claude. Two requests are involved. Claude's request goes to your authorization server and asks for access to the person's account with you. Your sign-in request, nested inside it, goes to `auth.claude.com` and asks who the person is. Your server saves Claude's request when it arrives, and that saved copy supplies the `redirect_uri` and `state` for each redirect that reports an outcome to Claude.

Two error values cover the unsuccessful endings. The first, `error=access_denied`, represents a refusal by the person. Send it when they decline on your permission screen, the page where they allow an OAuth client such as Claude to access their account. It also applies when your sign-in request comes back with `access_denied`, though only after an intermediate step. Hold on to Claude's request, show your login page with a way to cancel, and redirect with the error if the person chooses to cancel.

The second value, `error=server_error`, represents a failure. When your sign-in request fails for any reason other than `access_denied`, keep Claude's request and offer another attempt. Redirect with `error=server_error` if the retry fails too.

Time limits all of these redirects. Once more than 30 minutes have passed since you saved Claude's request, Claude refuses the redirect. In that case your server doesn't redirect and asks the person to connect again from Claude.